**Q: Checking something: standing repricing rules and price bands live in the host's config rather than in the merchant agent's skill, yes? And how does the agent know why a floor exists?**

Yes. According to the pricing-promotions skill in Anthropic's anthropics/commerce-agents repository, standing repricing rules and price bands belong to the host's configuration. They reach the merchant agent as the range and caps that pricing context returns through `get_pricing_context`. The reason for a floor, the lowest price in that range, is carried in the `min_price_basis` field, which says whether the floor is the item's cost or a store rule. When a floor decides the answer, the skill tells Claude to say which of the two it is.